**Q: I just installed Claude in Outlook and I'm nervous. If I say "reply to Dana," will it fire off an email before I've seen it?**

The Claude for Outlook add-in can't send through its own access. It doesn't even request the `Mail.Send` permission. A reply shows up unsent in Outlook's compose form, an invite shows up unsent in the appointment form, and you are the one who clicks Send.

Connectors are the exception to know about, because their access is separate from the add-in's. A connector such as Microsoft 365 is able to send mail, messages, or invites. Sending mail or Teams messages through the Microsoft 365 connector requires your approval every single time, so you will see an approval card first.